**A 403 from List Slack Workspaces has more than one possible cause**

*I assumed a 403 from `/v1/organizations/claude_tag/slack_workspaces` always means a single thing, so my script branches on the status only. Is that enough?*

It isn't. The beta Claude API method List Slack Workspaces (`GET /v1/organizations/claude_tag/slack_workspaces`), which lists an organization's set-up Claude Tag Slack workspaces, documents four error codes of its own, and every one of them comes with HTTP status 403:

- `api_key_scope_missing`
- `claude_tag_writes_not_enabled`
- `compliance_configuration_restricted`
- `organization_level_scoped_api_key_required`

A check on the status can't separate these four cases. Read `error.details.error_code` in the response body, which holds one of these strings, and branch on that value instead.